**Decision guide: when answers from Claude should come through RAG**

*Where must the answer come from?*

Some questions can be answered from Claude's general training knowledge. Others concern a developer's own material, such as what a company's software engineering department did this year according to its report. Retrieval-augmented generation (RAG) fits the second case, because it lets Claude answer based on those specific documents. RAG does this by looking up the most relevant passage and placing it in the prompt.

*What has to be built?*

A complete RAG pipeline, as taught in the Claude Academy course on Claude with Google Cloud's Vertex AI, has six parts. The source text is broken into chunks, the chunks are turned into embeddings (numerical representations of text), and the embeddings are stored in a vector database. A user's query is then embedded, similar embeddings are found, and a final prompt gives Claude both the question and the most relevant chunk.

*When does each part run?*

| Work | Timing |
|---|---|
| Chunking the documents | Ahead of time |
| Generating embeddings for the chunks | Ahead of time |
| Storing embeddings in the vector database | Ahead of time |
| Embedding the query | On every query |
| Finding similar embeddings | On every query |
| Building the prompt for Claude | On every query |

A team planning a RAG application should expect two separate pieces of work: a preprocessing stage that prepares the documents before any question arrives, and a query path that finds context and supplies it to Claude automatically whenever a user asks something. No one picks the passage by hand at query time; the similarity search selects it.